**Keywords from outside JSON Schema**

Schemas borrowed from other specifications can carry vocabulary that JSON Schema itself doesn't have. For Claude's structured outputs, which shape the response to a JSON schema sent with the request, delete those foreign keywords before placing a plain schema in `output_config.format`. This cleanup comes in addition to removing unsupported features and setting `additionalProperties` to `false` on every object. One example of a keyword to delete is OpenAPI's `nullable`.